To avoid touching YAML, a freelancer running a restaurant's menu-translation agent decides to move ordinary server options into environment variables, one at a time. The tables of settings list a variable for most of them, so it looks harmless.

In the Docker Compose stack for self-hosted Claude Managed Agents, that shortcut can cause an outage. Unless Anthropic's documentation says to, don't set an environment variable for a setting that belongs in the settings file. If the file depends on that setting, `docker compose up` can fail and leave the server down.

The safe route is to edit `compose.config.yaml`, beside `docker-compose.yml`, then run `docker compose restart cma-server` and confirm that `docker compose ps cma-server` shows `healthy`. Environment variables remain the place for credentials, which never go in the settings file.